At a sports coaching company, an engineer is writing a Linux service that should receive both a trainer's camera picture and whatever the trainer shares on screen. He wants to know what carries that unprocessed picture data and where it ends up. The Zoom Video SDK for Linux splits the job between two classes, according to the API reference bundled with the partner-built Zoom plugin for Claude.

`IZoomVideoSDKRawDataPipe` is the raw data pipe for video and share, the channel for that data. `IZoomVideoSDKRawDataPipeDelegate` is the video/share raw data sink, the receiving end. Both descriptions name video and share together, so the same pair of classes applies to the camera picture and to the shared content. The reference lists them among the raw data interfaces, next to `YUVRawDataI420`, the handler for YUV raw data in I420 format.